With room for only two certificate authorities (CAs) on an MCP tunnel in Claude Enterprise, a CA that setup rejected may need to go before its replacement arrives. Ask an Owner to revoke it when both conditions hold: you need a new CA, and no install uses the rejected one. Add the new CA after that. This sequence follows the setup failure `the CA that you supply is not usable`, and the remainder of that message states which requirement was missed.